**I assumed upgrading a project just replaces its ID. Which one do I put in my filter now, old or new?**

Put in both, because nothing gets replaced. A classic project, the kind that bundles chats, keeps its `claude_proj_` ID after an upgrade, and the upgrade creates a project with its own `chan_` ID. Claude usage and cost reports (beta, header `analytics-usage-cost-2026-08-24`) can therefore list the project under both IDs.

In `claude_project_ids`, add one entry for each ID:

```
claude_project_ids[]=claude_proj_...&claude_project_ids[]=chan_...
```

If you send that URL with cURL, add the `-g` option so that the brackets go out as written. A report row's `claude_project_id` is one place to get the IDs.